**Q: Our admin controls plugins and hasn't enabled Operations in Claude Cowork. I assume that means I can't do the vendor negotiation prep until they do?**

You can go ahead now. The Operations plugin is optional for preparing a vendor negotiation in Claude Cowork. It supplies `/vendor-review`, a skill already structured to diff two contract versions and build leverage from usage and comparables, but the plain prompt works without it. Skip the plugin step and put the current agreement, the renewal proposal, your usage export and the comparable quotes in one working folder. Then ask Cowork for a redline table of every material change (clause, current, proposed, our position) and a one-page brief with your leverage, likely pushback, three asks ranked by value, and the walk-away line.